**Asking Claude Cowork for a week's on-call summary**

To get a brief that the next on-call engineer can act on, ask Claude Cowork to cover the last 7 days of pages and incident channels, customer-support escalations from #support-escalations, and production deploys. Have it note three things per item: the status (resolved, monitoring, still open), the one-line cause if known, and what the next on-call should watch. Finish by telling Cowork to write the result to the on-call folder and post it to #oncall. Together these instructions make up the example on-call handoff prompt for Cowork.